Your Claude usage can drop faster on some requests than on others, because tokens are spent on every step that Claude takes. A quick question costs comparatively little. Asking Claude to run code, build files, or act through your browser and connected apps costs more. Those are the multi-step tasks that Claude Cowork, available on paid plans, is designed to handle.